**If a matter never went through intake, I assume `/matter-close` will just create a log entry for it and close it in one go?**

No. The matter-close skill in Anthropic's litigation-legal plugin has a conflicts gate that it labels unbypassable. Claude is told to look for the matter's slug in `_log.yaml`, the matter log, before closing anything. When the slug is missing, Claude is to refuse and explain the two possibilities: the slug is wrong, or the matter was never intaken through `/litigation-legal:matter-intake`. The scripted reply advises checking the slug first and adds that, if intake never happened, "there's no row to update and no file structure to close."